Thirty days after her pilot team went live with an AI-assisted process, engineering director Lucía has to decide whether other teams should follow. Anthropic's article "The path to an AI-native SDLC" says to compare results to the baseline, record the gaps, and add more teams if the speed target is hit while reverts stay flat.

Its grid for judging a pilot after 30 days live, which uses shipping in 15 days as the speed mark, gives four outcomes. If the team ships in 15 days and the revert rate is not up, roll out to more teams. If it ships in 15 days but the revert rate is up, add tests for missed bugs. If shipping takes longer and reverts are not up, recheck the bottleneck. If it takes longer and reverts are up, go back to shadow mode, where Claude reviews without acting.